Retry, throw or drop: a failed event send has one of these outcomes in the TypeScript reference loop for Claude Managed Agents (beta). Aborts, errors other than `Anthropic.APIError`, 401 and 403 are thrown. Statuses 408, 409, 429 and 5xx wait on `sleep(10_000, undefined, { signal })` from `node:timers/promises` and try again, and a missing status joins them through `error.status ?? 500`. Any other status under 500 discards the event, as happens once a session is archived. This logic surrounds `sessions.events.send(session.id, { events: [event] }, { signal })` and adds to the SDK retries raised by `client.withOptions({ maxRetries: 10 }).beta.sessions`.